Business jumped this year for Nadia, a US interior designer, and she asks whether last year's tax bill has any bearing on what she should be paying now.

That comparison appears in the tax-season-organizer skill from Anthropic's Small Business plugin as the safe harbor check, the sixth and last step of its quarterly estimate calculation. The step tells Claude to note whether the user should verify their estimated payments against prior-year tax. The benchmark is 100% of the prior year's tax, or 110% if adjusted gross income (AGI) is over USD 150k.

If Nadia's prior-year tax was USD 10,000, the figure to verify against is USD 10,000, or USD 11,000 when her AGI is over USD 150k. The skill produces prep material for a CPA, so the note goes to her accountant along with the estimate.